`autoModeEnabled` is a Claude Desktop managed setting, and a value of `false` does not stop provider checks on shell commands. Release v19.39161.1 (2026-12-17) reported that, even under `false`, the organization's provider now checked the Claude tab's shell commands in Manual mode on more providers: Amazon Bedrock, Vertex AI, Foundry, Claude Platform on AWS, and Claude Models on Google Cloud (Anthropic managed). On Amazon Bedrock, Sonnet 4.5, Opus 4.1, and older models were excepted.